**Q: Quick way to confirm `clear-addin-cache.ps1` even parses on Windows?**

The `verify` skill in the claude-for-msft-365-install plugin uses this parse check, run on a real Windows host against Windows PowerShell 5.1 before any behavioural tests:

```powershell
$e = $null
[System.Management.Automation.PSParser]::Tokenize(
  (Get-Content -Raw .\clear-addin-cache.ps1), [ref]$e) | Out-Null
if ($e.Count) { $e | ForEach-Object { $_.Message } } else { 'parse ok' }
```

It reads the file with `Get-Content -Raw` and passes the text to `[System.Management.Automation.PSParser]::Tokenize`, with errors collected in `$e`. When `$e.Count` is non-zero, it prints each error's message. Otherwise it prints `parse ok`.